A company whose Claude usage is spread over child organizations under one parent may want a report that covers them together. What makes this possible is the level at which the credential is created: it has to be made at the parent organization. The credential itself is a key with the `read:analytics` scope, sent to the Usage and Cost Analytics API, a beta API that reports historical token usage and cost.